**Moving to the current plan ahead of schedule**

Nadia is the IT director at a media agency. She is tired of shuffling a few higher-limit seats among staff, and her Claude contract has eight months left. She wants to know whether the two-tier arrangement ends on its own and whether she can leave it sooner.

Her agency is on a seat-based Claude Enterprise plan with legacy Standard and Premium seats. At the next contract renewal, the plan transitions to the usage-based single Enterprise seat model. That seat is priced per user per month, billed annually, and includes Claude on web, desktop, and mobile, as well as Claude Code.

To migrate before renewal, Nadia reaches out to her Anthropic Contact or Anthropic's Sales team. Beforehand she should review spend limits in Organization settings > Usage, since they count all usage after the move.